**Tracking a browser download from its start (Claude Messages API)**

When a browser toolset call begins downloading a file, the caller picks an identifier for that download and keeps using it in every state change that reports the same file. The address to record is the one that served the file after all redirects. In the Claude Messages API these two values go in `download_id` and `url`, on an entry in the `state_changes` array of the `browser_state` block returned in a `tool_result`. The entry that announces the beginning has the type `download_started`.

```json
"state_changes": [
  {"type": "download_started", "download_id": "invoice-3", "url": "https://cdn.example.com/invoice.pdf"}
]
```